A platform engineer named Sunita is writing one client wrapper that must read stored notes for three teams: one calls Anthropic directly, one goes through AWS, and one goes through Google Cloud. She was about to create three separate configuration blocks for version and beta flags.

For the beta Retrieve a Memory endpoint, the example requests use identical values on all three platforms: the Claude API, Claude Platform on AWS, and Google Cloud (Anthropic managed). Each sends these two headers:

```
anthropic-version: 2026-10-21
anthropic-beta: agent-memory-2026-07-22
```

Sunita can define that pair once and share it. What differs between the examples is the URL and the authentication: an API key as bearer token on the Claude API, SigV4 signing plus `anthropic-workspace-id` on Claude Platform on AWS, and a gcloud access token on Google Cloud.